A publicist represents a restaurant called Harvest. Searching through saved AI assistant answers, she finds the word many times, but some hits concern harvest season while others place the restaurant among suggested spots for dinner. A raw count would mix them together. The `ai-visibility-entity-mentions` skill in AI Visibility - Automations.app, a plugin in the Claude marketplace, is meant for this kind of sorting. Its listing says that the skill classifies entity mentions and distinguishes shortlist inclusion from incidental matches. An entity is a named thing, such as her client's restaurant. Shortlist inclusion means that the name is among the options an answer puts forward, whereas an incidental match is an appearance that happens only in passing. That distinction separates the dinner suggestions from the seasonal references in her collection.